Emeka deploys new request settings for his sales coaching tool in the middle of the day. Fresh conversations run fine, while those that began before the release fail on their next turn with HTTP 400.

The tool uses Threads in the Claude API's Messages API (`POST /v1/messages`), and some fields must stay the same across a Thread's turns. When one differs from the value stored with the Thread, `error.details.error_code` is `thread_fingerprint_mismatch`. The error message names each such field, so Emeka can see which of his changes caused it.

For ongoing conversations he can send the stored values again. If he wants the new values to apply, he replays the full conversation with this field in the request body:

```json
{"thread": {"type": "create"}}
```